Token spending on a fact-checking assistant for a science magazine looks high for what editors ask of it. Most requests concern a single citation. The system prompt, written in a hurry, says: "Always use a workflow run."

That line should go. In Claude Managed Agents (beta), a workflow run is a job that the agent plans and spreads over multiple agents, and every agent in a run uses tokens. The trigger line in the system prompt should name the tasks in the agent's own domain that call for a run, such as checking many sources or scanning a whole repository, and also name the small tasks that the agent does itself. For the magazine:

```text
When an article cites many sources that need checking, start a workflow run that checks them in parallel and combines the results. Verify one or two citations yourself, without a run.
```

A session budget is also advised whenever workflows are on.